`mcp_servers` and `tools` both need the new name when you rename an MCP connector server that Claude Sonnet 5.6 rejected. In a running conversation, change the `server_name` of every `mcp_tool_use` block that you send back too. That step edits earlier turns, so send the `thinking-binding-controls-2026-08-01` beta header and keep `prefix_mismatch_behavior` at `"drop_block"` until the conversation ends. The API then drops the failing thinking blocks.

```json
{
  "thinking": {
    "type": "adaptive",
    "block_binding": { "prefix_mismatch_behavior": "drop_block" }
  }
}
```